Leaving out the `refresh` block (`Refresh` in C# and Go) only postpones the 403 for sandbox code that creates an `mcp_oauth` vault credential or updates its `auth` (`Auth` in C# and Go). The same calls for `static_bearer` credentials without `refresh`, and for `environment_variable` credentials, follow an identical timeline. A key from outside the session's organization starts failing in stages from December 14, 2026, and a key from the session's organization fails from a later date. This applies to `limited` cloud sandboxes in the Claude Managed Agents beta.